# Change request: stop a research agent from citing one website

**Requested change.** A team runs a research agent on Claude Managed Agents (beta) in an `unrestricted` cloud environment. It wants to add `rumors.example.net` to `blocked_domains` on `web_search` and `web_fetch` so that the agent never sees that site's articles.

**Decision.** Returned with a different change.

**Why the blocklist falls short.** `blocked_domains` (`blockedDomains` in Java and PHP, `BlockedDomains` in C# and Go) stops the hosts it names and their subdomains, and nothing else. A web archive, cache, mirror or unlisted related domain can still deliver the same articles. It should not be relied on for security.

**Why the environment does not help.** Only a `limited` environment constrains the web tools, through its `allowed_hosts` list. An `unrestricted` environment places no limit on them, and neither does a self-hosted sandbox. The guidance is to put `allowed_domains` on both tools whatever the environment type.

**Approved change.**

1. On `web_fetch`, set `allowed_domains` to the sites the agent needs and no more. A fetched URL can carry data to the site it points to, which makes this list a security control.
2. On `web_search`, set `allowed_domains` to sites the team trusts to be accurate. Results include page text, so the list also decides whose text the agent reads. The search query still goes to the search provider.

**Organization-wide option.** An administrator can restrict domains, or turn off web search or web fetch, on the Capabilities page of the Claude Console, and those settings carry into Managed Agents sessions. With domain restrictions in place, a result or URL has to pass two tests: the organization's restrictions and the tool's own lists. With a tool turned off, the agent receives an error result for each call and the session carries on.